**After a takeover, the new model picks up at the refusing model's last sentence, right? That's how we designed our document editor.**

That design needs adjusting. In a Resumable Messages turn on the Claude API (a beta feature), the `fallback` block marks where another model takes over a turn that Claude refused. Text from the refused output that has no tool result after it isn't continued from its final word. The other model starts that text again after the `fallback` block.

If Claude completed three paragraphs of a summary with no tool result following them and then refused, the new model begins the summary afresh. Your editor should drop the earlier paragraphs from what the user sees while leaving those blocks in `messages`.